To save eval budget, the makers of a math-tutoring app on the Claude API test only the lowest and highest effort settings of a model, then draw a straight line between the scores. They also plan to reuse that line for another model family.

Both shortcuts are unsafe. Effort curves, meaning eval score plotted against effort level, are specific to each Claude model family, so one family's curve does not describe another's. The curves are also not always monotonic. Measured cases include a family where medium effort beat high effort, and a score curve with a knee that sampling only the endpoints cannot see.

The tutoring team should measure each family on their own eval. They should treat an intermediate setting such as medium as unknown until it has been run, since the two endpoint scores do not determine it.